A news aggregator reaches Claude through Claude Models on Google Cloud (Google managed) and wants headlines summarized more quickly. An analyst fills the forecast with per-token figures from Anthropic's price table and asks the developer to confirm them.

The developer should check the price source first. The quicker option is fast mode, set with `speed: "fast"` in the Messages API, and on this platform it is available for Claude Fable 5.2, Claude Mythos 5.2, and Claude Opus 5.6. On the Google managed offering, Google Cloud sets fast mode prices. Anthropic's listed figure for Claude Opus 5.6, $8 USD input and $40 USD output per million tokens, therefore shouldn't be assumed to apply. The forecast should use Google Cloud's prices, found through Cloud platform pricing. Google Cloud also manages rate limits and quotas on this platform.